**Anthropic Java SDK 2.2.0**

Anthropic Java SDK 2.2.0 was released on 2025-07-18 with four features. The API layer gained support for Search Result Content Blocks. The client gained a `withOptions` method and per-endpoint base URL support. The Vertex integration gained support for the global region endpoint. A further entry for search result content blocks followed in 2.4.0 (2025-08-08).